`input_tokens_per_minute_cache_aware` is a rate limiter type in the Claude API that does not count cache reads, that is, input tokens read from the cache. According to the beta workspace rate limits reference, an organization's input-token limit usually has this type on current models. The reference says "usually," so it does not claim this for every case.